**Hi all! Our Authorization Server supports `offline_access`, so I figured I'd be helpful and list it under `scopes_supported` in my MCP server's Protected Resource Metadata too. Good idea?**

It's better to remove it. Model Context Protocol proposal SEP-2207 (created 2026-02-04) says MCP servers SHOULD NOT include `offline_access` in `scopes_supported` in Protected Resource Metadata, the metadata that describes your server as a protected resource. The scope is not specific to a resource. It is a matter between the client and the Authorization Server. Note that a field with the same name, `scopes_supported`, exists in the Authorization Server metadata, and that is where clients look for `offline_access`. The current MCP specification takes precedence over this historical proposal.